In a chat group, a computer science student finds a stranger's plugin that promises to add handy panes to Claude Code. It looks useful, and he assumes that code like this runs in a walled-off space where it can't do harm.

That assumption is wrong. The plugin contains a Claude Code mod, a small TypeScript function that hooks into what Claude Code does and runs before it, after it, or instead of it. A mod can rewrite a prompt or block or retry a tool call. Anthropic's warning is direct: "Mods aren't sandboxed, so install them only from sources you trust." Since he doesn't know the author, he has no basis for trusting this one and should not install it. If he still wants the panes, he can ask Claude Code to write a mod, which it can install and hot reload in his session.